**Why ultrareview can fail in your home directory**

Claude Code never saves trust for the home directory, so accepting the workspace trust dialog there has no lasting effect. For that reason `claude ultrareview` can exit with code 1 and print `Error: Workspace not trusted. <folder> is your home directory` without starting a review. Two options exist. Move to a project directory, accept the dialog there once by running `claude`, and review from it. Or, on v2.1.309 or later and only for trusted code, trust the folder for one run:

```bash
claude ultrareview --trust-workspace
```